The first turn of a Claude API conversation that combines thinking with tool use has two input components: the tools configuration and the user message. Its output has three: a thinking block (Claude's reasoning), a text response, and a tool use request. All five components count toward the context window, which is the text the model can reference while generating a response, including that response. The three output components are each billed as output tokens.